Specialized Access is the Cyber Verification Program (CVP) tier for organizations that specifically focus on red teaming systemically important infrastructure. Anthropic reviews every application for it in depth, in collaboration with the US government. To qualify, an organization must show that it's authorized to test these types of systems and detail the activities it can't accomplish in the Red Team Access tier. Most critical infrastructure organizations working on defense don't need Specialized Access.